**The `ip_ranges_version` body parameter**

`ip_ranges_version` is a string sent with the Claude API's beta Replace IP Allowlist request, `POST /v1/organizations/ip_allowlist`. Its value comes from the read or the replace that the change is based on. If the list has changed since that version and the request would change it, nothing is saved, and the response is `409` with the error code `ip_allowlist_version_mismatch`. To recover, read the list again, reapply the change to the fresh list, and send the new version.